Three colleagues at a furniture maker are preparing to sell a new chair line abroad. Before the packaging is printed, they have to learn whether the chosen name is already registered in other countries, and looking through the official records one at a time is slowing the launch.

Clarivate IPOne CompuMark Trademarks, a plugin in the Claude marketplace on claude.com, addresses that job. Its listing says that the Clarivate IPOne CompuMark Trademark MCP server helps teams search, review, and validate trademarks faster across global trademark registers. The speed claim is the listing's own.

Those three activities match the team's steps: search for the name, review the records that come back, and validate what was found. They would start from "Add to Claude" on the plugin's listing, whose tools include `ip-one___trademark-search`.